`GoogleCredentials` is a class that comes up when the Anthropic Java SDK is set up to reach Claude through a cloud platform. It lives in the package `com.google.auth.oauth2`, outside the `com.anthropic` packages that hold the SDK's client and message types. Java code that refers to it uses this import:

```java
import com.google.auth.oauth2.GoogleCredentials;
```